**Sorting drill: four organizations, one model**

Each organization below has legacy zero data retention (Legacy ZDR) and wants Claude Opus 5.6 under it. The cases are tried in a fixed order (platform, cloud provider, account team, no account team), and the first match governs.

**A. Runs a platform offering Claude to its customers and has an account team.** The platform case comes first. The account team must confirm eligibility, and the company must also accept the Platform Zero Data Retention terms, unless terms it signed earlier cover the model. If the account team confirms that it has only non-promptable offerings, those offerings don't need the terms.

**B. Uses Claude internally through Amazon Bedrock and has an account team.** The cloud provider case outranks the account team case. The organization asks its account team whether the model can be used there with zero data retention, and on Amazon Bedrock AWS can confirm eligibility as well. Without Anthropic's confirmation, the model is used with 30-day retention. After the Anthropic account team confirms, internal use requires no additional terms with Anthropic.

**C. Calls the Claude API directly, runs no platform, and has an account team.** This is the third case. Confirmation from the team opens internal use and non-promptable offerings with nothing further to sign. A promptable offering first needs acceptance of the Platform Zero Data Retention terms, unless already signed terms cover Claude Opus 5.6. The same split between uses applies to organization B.

**D. Calls the Claude API directly, runs no platform, and has no account team.** Only this case goes to the Verification Portal, and an organization that already qualifies for Enterprise Frontier Safeguards doesn't need to apply.

These cases don't govern requests that use Enterprise Frontier Safeguards or apps that use App Attest.